Claude's cloud browser, a beta browser on Anthropic's servers that is rolling out gradually on Pro, Max, and Ultra plans, tries to hide one-time codes that a user enters after taking control. A one-time code can be hidden from Claude only if the website marks the field as a one-time code field. Since this depends on how the website is built, users shouldn't rely on the code being hidden.